**Steps for auto-installing just one plugin from a marketplace on our inference gateway?**

In Claude Desktop on 3P this takes two settings, and it works for a `url` marketplace on your inference gateway's or bootstrap server's origin. First, keep the configuration entry at `"available"`:

```json
{
  "source": "url",
  "url": "https://plugins.acme.example.com/claude/marketplace.json",
  "credentialKind": "inferenceCredential",
  "installationPreference": "available"
}
```

Second, edit `marketplace.json`. Next to the plugin's `name`, add `installationPreference` with `"auto_install"` or `"required"`, and supply a `sha256` for the plugin's archive.

Other entry values change the outcome. An entry set to `"auto_install"` or `"required"` imposes that value on all plugins. With `"by_plugin"` (20.3155.0 or later), any level the entry gives a plugin overrides the one in `marketplace.json`.